To put files back the way they stood at an earlier user message in a TypeScript Agent SDK session, two things are needed. First, set `enableFileCheckpointing: true` in the options passed to `query()`; the restore requires it. Second, call `rewindFiles()` on the returned `Query` object with that message's ID. A preview of what would change is available by adding `{ dryRun: true }`.

```typescript
import { query } from "@anthropic-ai/claude-agent-sdk";

const q = query({
  prompt: "Analyze this code",
  options: { enableFileCheckpointing: true },
});

// later, with userMessageId holding the ID of a user message
const preview = await q.rewindFiles(userMessageId, { dryRun: true });
await q.rewindFiles(userMessageId);
```